**How the analyzer subagent selects transcripts and reports back**

The analyzer subagent in eval hill-climbing for a Claude-powered app scans train-split scores to choose which transcripts to read. It is free to work as it likes: sorting by the target metric, diffing low versus high scorers, correlating across metrics, or spotting cases stuck flat across rounds. It returns a proposed change with a short rationale that cites the specific traces motivating it. That rationale is saved to `vN/change.md` for the round.